Each customer needs to be eligible, and each needs an approved user profile (the API record identifying their requests), when two things are true of your Claude-based product. First, you hold the key and the safety data bucket. Second, your end users can send open-ended prompts and receive open-ended output. You decide the second point with a test that sorts offerings into promptable and non-promptable, where yes means promptable. This rule belongs to Enterprise Frontier Safeguards (EFS) for customer traffic, currently in beta.